While hand-building an Amazon S3 bucket for a Claude-based event ticketing assistant, an engineer finds the list of expiry rules long. He plans to merge them into one simple rule of his own and to write the rest of the bucket's configuration from memory.

For customer-owned storage in Enterprise Frontier Safeguards (EFS), the beta that keeps a workspace's Sealed Safety Data in your own bucket, his plan breaks the setup twice. **Test setup** in the Claude Console fails when one of the template's required lifecycle rules is missing, and it also fails when the bucket has another rule that expires objects.

He downloads the CloudFormation template from the **Create in AWS** step of the **Connect storage** dialog. From it he copies the lifecycle rules, the S3 Inventory configurations, and the bucket policy, adding no further lifecycle rule.